The owner of a small bakery is asking Claude for a website and doesn't want lettering that looks like a generic template. He has no idea how to phrase that request.

Wording he can borrow appears in the `<use_interesting_fonts>` block of `FRONTEND_AESTHETICS_GUIDE.md`, a prompt guide in Anthropic's archived repository `anthropics/riv2025-long-horizon-coding-agent-demo`. The block tells Claude:

```
Select distinctive, unique typography that matches the design context. Avoid generic choices like Inter, Roboto, Arial, etc.
```

The instruction has two halves. The typography should be distinctive and suited to what is being designed, which here is a bakery's site. And Inter, Roboto and Arial are named as examples of generic fonts to stay away from, with "etc." leaving the list open. The block adds, "Push yourself to make interesting, design appropriate font choices."